**I set `API_TIMEOUT_MS` to two minutes in my Python Agent SDK app, but a response streamed for much longer. Isn't that the total time limit for a request?**

No, it covers only the first phase. `API_TIMEOUT_MS` is the number of milliseconds that each Claude Code request attempt may wait for response headers. Once the headers arrive, the variable places no limit on how long the streaming response continues, so what you saw is expected. The default is `600000`, and the value applies to the main loop and to every subagent.

```python
from claude_agent_sdk import ClaudeAgentOptions

options = ClaudeAgentOptions(env={"API_TIMEOUT_MS": "120000"})
```

A response body that stops streaming after the headers is handled by a separate mechanism, the stream watchdog, whose timeout is `CLAUDE_STREAM_IDLE_TIMEOUT_MS`.